*Nervous first-timer here. If I point `drop_block_probe.py` at hundreds of captured conversations by mistake, will it start billing me right away?*

No. The probe, which replays captured Claude API requests to find `thinking` blocks invalidated by history edits on preserved-thinking models such as Claude Fable 5.1, sends nothing unless you pass `--yes`. Run without it, the script prints its plan and stops.

Once you add `--yes`, every `/v1/messages` replay is billed, so limit the first run. `--max-requests` caps the number of requests, and `--max-conversations` caps the number of conversations. Estimate the cost of the whole measurement from your captures and get it approved before that first paid run.